**Incident review: dropped replies in a support chat tool during a busy hour**

*What happened.* Our chat tool, which calls the Claude API through an Anthropic SDK, showed an error to some users for part of an afternoon. Most failed calls returned HTTP 529 with the type `overloaded_error`. A few returned HTTP 500.

*What the errors meant.* A 529 is the Claude API's answer when demand is high or service capacity has been reached. It describes a passing state of the service, and the same request may be sent again.

*Why users still saw failures.* We had left the SDK's retry setting alone. The Anthropic SDKs retry 429 and 5xx responses automatically, waiting longer after each failure (exponential backoff), with a default of `max_retries=2`. When the retries ran out, our code had no further plan. A bulk ticket-tagging task also fired all its requests at once during that hour.

*Actions.*

1. Keep exponential backoff as the first response to a 529.
2. Put requests that still fail into a queue instead of discarding them.
3. Spread the tagging task's requests over time.
4. Evaluate a different model for tagging. Haiku is often less loaded, though "often" is not a guarantee.
5. Check status.anthropic.com when 500s keep arriving after backoff. Nobody did so that afternoon.

*Out of scope.* The queue must not be used to keep resending a 429 caused by the usage tier's monthly spend cap. Retries of that error fail until access resumes.